**Q: In the Claude MCP tunnel compose setup, cloudflared points at `localhost:8080`, yet the proxy is a separate container. How does that connect?**

The `network_mode` line makes it work. Setting it to `"service:mcp-proxy"` has `cloudflared` share the network of the proxy service, `mcp-proxy`, which is configured to listen on `:8080`. Here is the entry under `services:` in the Docker Compose quickstart for MCP tunnels on Claude Platform (research preview):

```yaml
  cloudflared:
    image: cloudflare/cloudflared@sha256:0e56c13c7058fcef9c4f0e7d83372f82330548dbf8f8b366f3d8b506526d93b2
    command: tunnel --no-autoupdate run --url http://localhost:8080
    environment:
      - TUNNEL_TOKEN
    network_mode: "service:mcp-proxy"
    restart: unless-stopped
```

The `cloudflare/cloudflared` image is pinned by digest. `TUNNEL_TOKEN` has no value in the file because it is passed in from your environment, where you export the token copied from the tunnel's page in the Claude Console.